# Worked example: building and testing a project inside the Agent SDK sandbox

A developer on macOS wants an agent to build a project and run its tests, with the shell commands sandboxed. The tests start a local dev server. With the TypeScript Agent SDK, the program is:

```typescript
import { query } from "@anthropic-ai/claude-agent-sdk";

try {
  for await (const message of query({
    prompt: "Build and test my project",
    options: {
      sandbox: {
        enabled: true,
        autoAllowBashIfSandboxed: true,
        network: {
          allowLocalBinding: true
        }
      }
    }
  })) {
    if ("result" in message) console.log(message.result);
  }
} catch (error) {
  console.log(`Session ended with an error: ${error}`);
}
```

**Step 1: turn the sandbox on.** The `sandbox` option takes a `SandboxSettings` object, which enables command sandboxing and configures network restrictions from code. `enabled` defaults to `false`, so without this line no command is sandboxed.

**Step 2: auto-approve Bash.** `autoAllowBashIfSandboxed: true` approves Bash commands automatically while the sandbox is enabled. On Agent SDK v0.3.324 or later the default is `false`, so the example sets it explicitly.

**Step 3: let the dev server listen.** On macOS, `allowLocalBinding` permits processes such as dev servers to listen on ports and connect to localhost. It is `false` unless you change it.

**Step 4: catch the failure case.** Should the enabled sandbox fail its startup check, `query()` yields a `result` message with `subtype` set to `"error_during_execution"` and the reason in `errors`. A single-shot call like this one throws after yielding that error result. The try/catch keeps the exception from ending the program and logs it.